**Structure of the sample prompt in "Using Haiku as a sub-agent"**

In the Claude Cookbook recipe "Using Haiku as a sub-agent," the sample prompt generated by Claude Opus 5.5 opens by giving each Claude Haiku 5.5 sub-agent its context: the output will be combined with other agents' extractions from the other quarters of Apple's fiscal year 2023. The extraction work is then divided under numbered headings, including:

1. Document identification
2. Total net sales for the quarter
3. Net sales by category
4. Net sales by reportable segment
5. Key contributors to changes in net sales